**Q: I remember the /kb-article maintenance schedule as having the stale content check, the analytics review, the accuracy audit and the gap analysis all done quarterly. Correct?**

Only two of the four are quarterly. The `/kb-article` skill in Anthropic's customer-support plugin schedules the stale content check and the analytics review monthly. The stale content check flags knowledge base articles not updated in 6+ months, and the analytics review looks for articles with low helpfulness ratings or high bounce rates. The quarterly activities are the accuracy audit and the gap analysis. In the accuracy audit, the support team reviews top-traffic articles. The gap analysis identifies top ticket topics that have no knowledge base article.